Does a person need to see a tool's calls before they execute? If so, Claude Managed Agents (beta) offers `always_ask` for that tool. If the run is too long for call-by-call human approval, the server can check each call instead, with three possible outcomes: allow, deny, or pause for approval. That server check does not stand in for human review, and it should be backed by restricted networking, a narrowly scoped key, a budget and an idle-session alert. The permission policy providing it is `auto`.